**Frequently asked questions: switching on interleaved thinking in Claude Platform**

*What is it?*
It is reasoning that Claude performs between tool calls, once a tool has returned and before the next step.

*Do I have to enable it on the Messages API?*
It is on by default there, as part of adaptive thinking. The exceptions are Claude Opus 4.5 and Claude Haiku 4.5, which interleave only with the deprecated extended thinking and a beta.

*And in Managed Agents?*
It is always on. Managed Agents sets adaptive thinking itself, and interleaved thinking comes with it.

*My Claude Sonnet 5.6 agent thought after the first tool result but not the second. Is something broken?*
Not necessarily. Under adaptive thinking, Claude is the one that determines when a result calls for more thought, so thinking can follow one result and be absent after another.

*Does a multi-step tool workflow fail without it?*
No. Chaining tool calls works either way. Interleaved thinking changes the position of the thinking within Claude's turn, not the ability to call one tool after another.

*I want users to see something like a status line while tools run. Should I display the thinking?*
If the goal is a status line between calls with no reasoning on screen, use progress updates. They are the feature meant for that case.

*Is it eligible for zero data retention?*
Yes, interleaved thinking is eligible for zero data retention (ZDR). Restrictions apply to Covered Models, so eligibility of the feature is not unconditional for every model.